A first-time investigator is drafting a Phase 2 drug trial protocol and realizes she has written nothing about why the whole study might have to stop early. She finds a model in Anthropic's anthropics/healthcare GitHub repository, whose clinical-trial-protocol skill includes the asset FDA-Clinical-Protocol-Template.md. It is a suggested format for NIH-funded Phase 2 and 3 trials run under an Investigational New Drug (IND) or Investigational Device Exemption (IDE) application.

Section 10.1.2, Study Discontinuation and Closure, asks her to list the possible reasons for terminating or temporarily suspending the study. Its examples are a decision by the Principal Investigator (PI), a decision by the sponsor or funder, regulatory or other oversight bodies, review of serious, unexpected and related adverse events, noncompliance, and futility. She lists the reasons that could apply to her trial, then deletes the italic instruction text, as the template directs.